A reviewer at a HIPAA-ready Claude Enterprise organization is signing off on the move of Claude Desktop from a cloud provider. She assumes that because skills and plugins stay behind, the notes Claude kept about each user stay behind too.

The assumption fails where Anthropic has turned on the migration of memory, which it does separately for each organization. The Anthropic account team can confirm whether it is on. In that case Claude still copies the user's memory and project memory into Claude Enterprise on the same computer, and tasks running there can send the copied notes to Anthropic. What HIPAA-ready status changes is the later step: a project's memory doesn't go to the user's Claude account. To skip the copy, IT can keep `mcp__memory` in `disabledBuiltinTools` in the policy or profile, which requires Claude Desktop 20.24353.0 or later.